Reading a colleague's Node snippet, the Python developer of a crowdfunding-campaign tracker sees the browser object converted before it goes into the request, and wonders which conversion her own code needs.

It needs none. With the browser toolset, which is in beta in the Python and TypeScript SDKs for the Claude API, the two languages hand the driver to a hand-written `client.beta.messages.create` call differently. The driver is the object that operates the browser, a subclass of `BetaAbstractBrowserToolset20260801`. Python takes that object as it is:

```python
response = client.beta.messages.create(
    model="claude-opus-5-6",
    max_tokens=1024,
    tools=[browser],
    messages=messages,
)
```

TypeScript needs the result of `toJSON()`:

```typescript
const response = await client.beta.messages.create({
  model: "claude-opus-5-6",
  max_tokens: 1024,
  tools: [browser.toJSON()],
  messages
});
```

The colleague's snippet is right for TypeScript, and `tools=[browser]` is right for Python. Both forms apply when you write the loop yourself, without the SDK's tool runner.